Disabling a customer-managed encryption key (CMEK), or revoking Anthropic's access to it, doesn't always cut off Claude immediately. The change can take up to 1 hour to apply, and requests in flight during that hour might still succeed. Requests fail after that period. Within about an hour of the key being disabled, Anthropic can no longer decrypt the data that the key protects.